Sofia's script for a design agency was supposed to save a stored document to disk, yet all it received was a record describing the document. She had called the method that requests GET /v1/files/{file_id}.

The beta Files resource in the Anthropic TypeScript SDK separates a file's content from its metadata. `client.beta.files.retrieveMetadata(fileID, { ...params })` calls GET /v1/files/{file_id} and returns `BetaFileMetadata`, which is what Sofia got. For the content, she needs `client.beta.files.download(fileID, { ...params })`, which calls GET /v1/files/{file_id}/content and returns a `Response`.

```ts
// metadata: BetaFileMetadata
const meta = await client.beta.files.retrieveMetadata(fileID, { ...params });
// content: Response
const response = await client.beta.files.download(fileID, { ...params });
```

The two methods accept the same `fileID` as first argument, and their paths differ only by the trailing /content.